While reviewing pull requests at his desk, Viktor's phone keeps buzzing about Claude Code permission prompts he can already see on screen. He isn't typing in the terminal, so the pushes keep coming, and he has taken to muting the app and forgetting to unmute it.

Claude Code Remote Control has a presence setting for this. Outside server mode, setting the `CLAUDE_CLIENT_PRESENCE_FILE` variable to a marker file path makes Claude Code skip mobile pushes for permission prompts and questions any time he is at the machine.

The file has to be managed by another tool. Viktor configures a screen-lock listener or similar tool to create the file when his screen unlocks and delete it when his screen locks. Once he locks the screen and walks away, those pushes reach his phone again.